To find out whether a business comes up when a buyer's questions are answered, and which sites are cited, a Claude user can run Discovery research in the Rampify plugin. The work is split: Claude supplies the answers and Rampify keeps the record. The buyer questions are written fresh within the conversation, shaped by six playbooks covering category visibility, comparisons, scenarios, developer workflow, narrative and market opportunity.